On macOS, Linux, and WSL, a Claude Code subagent can end up holding two tools that are missing from the main conversation. Subagents normally draw their tools from what the main conversation has, so a tool absent there would be expected to be absent in the subagent too. On those three platforms, the two tools that a subagent can gain despite that are Glob and Grep.